An executor that dispatches Claude's browser actions needs to know three things per call: which toolset it belongs to, which action to perform, and with what arguments. In a Claude API `tool_use` block, `"toolset_name": "browser"` answers the first, the `name` field (for example `read_page` or `type`) answers the second, and `input`, limited to that action's parameters, answers the third. Expect multiple such blocks per turn. The actions are called member tools of the browser toolset, `browser_toolset_20260801`.